**I'm designing a database table for our Claude Academy training records. What fields does each record from the enrollments API carry?**

Every object in the `data` array from List Academy Enrollments (`GET /v1/organizations/academy/enrollments`, beta, Claude Enterprise organizations only) has nine fields:

- `id`: the enrollment's ID
- `type`: `"academy_enrollment"`
- `actor`: the member, as an object
- `course_id` and `course_title`: the course
- `status`: how far the member got, as an object
- `created_at`, `updated_at` and `badge_issued_at`: timestamps

Allow nulls in two columns. `badge_issued_at` is null while the member has no badge, and `course_title` is null when the course is no longer offered to the organization. Records can also leave the list without notice, such as when a member leaves the organization or deletes their Claude Academy data.